**Q: We haven't picked a language for this project yet, but I want to evaluate Agent Skills in the Claude API today. Am I stuck until we choose an SDK?**

You can start now. A client SDK is one of two acceptable toolsets for trying Agent Skills, which extend Claude with specialized expertise for tasks such as creating documents. The other is `curl` together with `jq`. Beyond those two utilities, you need:

- a Claude Console account, which you can sign up for at https://platform.claude.com/ (an existing account is fine),
- basic familiarity with making API requests,
- a way to authenticate, such as an API key exported as `ANTHROPIC_API_KEY`.

Once the team settles on a language, a client SDK for it fills the same role as `curl` and `jq`.